**Is there a separate command I must run to create a profile before logging in to it with Anthropic's `ant` CLI? And can I name it with an environment variable?**

The sign-in handles creation. If the profile that you name with `--profile` doesn't exist, it gets created:

```bash
ant auth login --profile work
```

This also makes `work` the active profile, meaning the one used by any command that names no profile, including a bare `ant auth login`. The active profile is `default` until you make another one active. You can name a profile through the `ANTHROPIC_PROFILE` environment variable as well, and a sign-in that names a profile that way makes it the active profile too.